**Q: My team is about to roll out Claude Code across the company. Does Anthropic have sample settings files somewhere that I can start from?**

A: The anthropics/claude-code repository on GitHub has them in its `examples/settings` folder. These are example settings files for Claude Code, the agentic coding tool that runs in the terminal, and they are primarily intended for organization-wide deployments. Treat them as starting points and adjust them to fit your needs. The folder's README carries a warning that the examples are "community-maintained snippets which may be unsupported or incorrect." It also states that you are responsible for the correctness of your own settings configuration.